Generic restriction messages cover the Claude API calls that are restricted in `limited` cloud sandboxes and have no wording of their own. In Claude Managed Agents (beta, header `managed-agents-2026-04-01`) there is one per status. Calls restricted with 400 get a message starting `Requests sent from a sandbox with restricted network access are not allowed to use this endpoint.` Calls restricted with 403 get `Access restricted by network policy. Contact IT Administrator.` Both come from the Claude API, and both are resolved by moving the call out of the sandbox.